**Q: I set `disableAutoUpdates` across our Claude Desktop fleet, but the Linux machines still got a new version. Did the setting fail?**

The setting didn't fail, because Linux updates take a different path. On macOS and Windows, Claude Desktop by default downloads its updates automatically from Anthropic's update server, and setting `disableAutoUpdates` to `true` stops that. On Linux, new versions of the standard Claude Desktop package arrive through apt, the system package manager, whatever value `disableAutoUpdates` has. Your Linux machines therefore keep receiving new versions through apt even with the key set. To stop updates of the standard package on Linux, turn off Anthropic's apt repository on those machines and have your IT team distribute each new version.